# Decision guide: why is the attestation `comment` null?

In the Claude Compliance API, `GET /v1/compliance/organizations/{organization_id}/security_posture` returns an organization's security controls. A control's attestation can include a saved `comment` and an `attested_by` object naming who attested. When comments are null, the top-level `comments_status` field tells whether they were read at all, and what to do next.

**If it is `available`:** comments were read. A null `comment` means that none exists, or that the attestation was saved moments ago.

**If it is `not_enabled`:** the endpoint does not return comments for this organization, and every `comment` is null.

**If it is `not_permitted`:** the API key holds neither `read:compliance_user_data` nor `read:org_audit`. Every `comment` is null, and so is every `attested_by`. Look at the key's scopes.

**If it is `requires_organization_key`:** the key was created somewhere other than this organization, for example for its parent organization. No comment is read, but `attested_by` comes back just as it would for a key created in the organization. Do not retry, because only a key created in the organization can read its comments. Switching to such a key is no guarantee either: this value says nothing about whether the endpoint returns comments for the organization.

**If it is `unavailable`:** comments could not be read for this particular response. A later request may succeed. Some causes persist, however, such as an organization's customer-managed encryption key that cannot be used.

**If it is anything else:** more values can be added to the field, so handle an unrecognized value as `unavailable`.